Connectors for Notion, Canva, Stripe, Figma, Socket, and Prisma were featured by Anthropic on July 14, 2025, alongside the launch of the Claude connectors directory, a listing of tools that connect to Claude. Anthropic's partners built these new connectors. They fell into two groups: Notion, Canva, and Stripe were given as examples of remote services, while Figma, Socket, and Prisma were given as examples of local desktop applications.